`signature`, the field that holds Claude's full thinking in encrypted form, decides what to do with a Claude API thinking block whose summary is missing. If the block has a signature, it goes back to the API in later requests in the same way as any other thinking block. Blocks without summaries aren't limited to interrupted responses: a response that finishes normally can also lack one. Code that reads thinking blocks should therefore accept an empty `thinking` field in every case.